Priya manages operations at a logistics firm. She wants to understand how AI agents are put together, but she has never written a program and assumes that any hands-on training would lose her in the first five minutes.

The breakouts in Anthropic's Agent SDK workshop fit her case. They are the `02-breakouts` part of the `anthropics/agent-sdk-workshop` repository, and each one has a participant pick a use case and build an agent for it. The parts are already made: she gets a box of pre-built components, namely tools and sub-agents, and decides which to combine and how to instruct the result. There is no code writing. Priya records her component picks and her system prompt in `config.py`, runs `./workshop breakout <name>`, and revises. Her time goes to selecting components, writing prompts and iterating fast.